Two years of development separated a simple auto-documentation feature from an assistant with full agentic capabilities at the data integration company Matillion. Through tool calls, the resulting assistant reaches almost all, though not the whole, of the functionality of the Data Productivity Cloud, according to Anthropic's case study. The assistant is Maia, which is powered by Claude.